**Q: I heard the seafood company Cooke only uses Claude with monday.com for contracts. Is that accurate?**

No, contracts are one of three areas. According to Anthropic's August 20, 2026 article on monday.com, Cooke, the family-owned seafood company from New Brunswick, runs project delivery, resource management, and contract management on Claude and monday.com together. On the project side, product managers use Claude to draft initial plans and status reports. For resources, director of strategy Patti Stevens says the two tools help Cooke read team capacity. In contract management, Claude automates the reporting and data prep for lifecycle workflows across 130 contracts.